**We call Claude through `bedrock-runtime`. Can we stream reasoning summaries there?**

*Q: An older ticket of ours says streamed thinking summaries need Anthropic's own API. We use Amazon Bedrock, and a sister team may move to Google Cloud. Is that ticket right?*

It isn't. Streaming a summary of Claude's thinking (`display` set to `"summarized"` in `thinking`) is stable on the Claude API and also on each of these platforms:

- Amazon Bedrock
- Amazon Bedrock (bedrock-runtime)
- Claude Platform on AWS
- Claude Models on Google Cloud (Anthropic managed)
- Claude Models on Google Cloud (Google managed)
- Microsoft Foundry

Your `bedrock-runtime` setup is covered, and your sister team is covered on Google Cloud whether it picks the Anthropic managed form or the Google managed one.